Holding a role that can manage encryption keys, `admin` for example, usually puts a member of a Claude API organization on Anthropic's emails about failing or recovering resources. That covers customer-managed encryption keys and customer-owned storage buckets, and the bucket messages come even when you have no key. Treat the workspace names in a key failure message as possibly incomplete: they are workspaces that the key management service (KMS) recently refused. These emails go out in addition to the `external_key.*` and `external_storage.*` events of organization webhooks (beta).